Zoom Agentic Search lets users search their Zoom conversations and their connected data sources in one place. The search therefore covers more than conversations held on Zoom, since data sources that have been connected are included as well. On the Claude Marketplace, where this Claude-powered enterprise search product is listed, the capability is called "Search across sources."